**The `cma-server-upstream` Secret and the Foundry API key**

`cma-server-upstream` is the Kubernetes Secret where `ANTHROPIC_FOUNDRY_API_KEY` goes when a self-hosted Claude Managed Agents server authenticates to Microsoft Foundry with a Foundry API key. If the server values file contains `earlierNames: true`, the Secret is named differently, so look up its earlier name first. A Docker Compose stack handles the key another way: you pass the variable to the server.